A backend developer, Tomás, is writing a small helper function that looks up one channel's configuration, and he has to decide what argument it should take and how to sanity-check it before making a network call.

For Claude Tag's Get Slack Channel endpoint, a beta organization endpoint of the Claude API, the only path parameter is `id`. It is a string, it is the channel's identifier, and it starts with `slch_`. The value fills the last segment of the route `GET /v1/organizations/claude_tag/slack_channels/{id}`. Tomás can therefore type his argument as a string and reject any input that lacks the `slch_` prefix. With the identifier stored in a shell variable named `ID`, the full address becomes:

```
https://api.anthropic.com/v1/organizations/claude_tag/slack_channels/$ID
```